**Q: Can I tell billing links from sign-in links by ID prefix in Claude Platform OAuth?**

The `ocon_` prefix won't tell you, because both kinds use it. In Claude Platform OAuth (currently in beta), a connection is the record of a link to your app, and there are two kinds that differ in what they join. A customer's connection ties that customer's Claude organization, its organization account with Anthropic, to one of your user profiles, which is the record in your own organization that stands for the customer. A sign-in connection ties one person's Claude account to your app. The difference has consequences for tokens: a customer's access token can bill only that customer, and a sign-in connection's access token can't bill anyone.